**Constraining and describing a tool's arguments**

Suppose a Model Context Protocol (MCP) tool should take a US state code of exactly two characters, with an explanation of the expected format. In zod, `.length(2)` sets the constraint and `.describe()` supplies the explanation. The example weather server does this for the `state` argument of `get_alerts`:

```typescript
z.object({
  state: z.string().length(2).describe("Two-letter US state code (e.g. CA, NY)"),
})
```

With the TypeScript MCP SDK (2.0.0 or higher), this zod object is assigned to `inputSchema` in the config passed to `server.registerTool()`.